An internal tool for tidying a logistics company's shell scripts needs one approval rule for all of its agent's tools, with two tools removed entirely. In Claude Managed Agents, a single `tools` entry of type `agent_toolset_20260401` covers both needs. Its `default_config` holds the defaults for the toolset, and its `configs` array holds settings for individual tools, picked out by `name`. With the Ruby SDK's `client.beta` namespace:

```ruby
agent = client.beta.agents.create(
  name: "Script Tidier",
  model: :"claude-opus-5-6",
  system_: "You clean up shell scripts.",
  tools: [
    {
      type: "agent_toolset_20260401",
      default_config: {permission_policy: {type: "auto"}},
      configs: [
        {name: "web_fetch", enabled: false},
        {name: "web_search", enabled: false}
      ]
    }
  ]
)
```

Here the `auto` permission policy, under which a tool call can pause for approval, is the default. The two named entries switch off `web_fetch` and `web_search`.